Because AI law changes faster than a model's training data, an effective date, threshold or obligation recalled from training may already be out of date and needs checking against a current source. Anthropic's AI Governance plugin, kept in the `ai-governance-legal` folder of the anthropics/claude-for-legal repository, addresses this with a list of the legal areas most likely to have shifted. That list carries a last-verified date of 2026-05-10 and is called the AI Governance Currency Watch, stored at `references/currency-watch.md`.